**Following a session's events: which method in which language?**

Receiving events such as `agent.message` and `session.status_idle` from a Claude Managed Agents (beta) session means opening its event stream, and the call isn't spelled alike everywhere:

| Where | Call |
| --- | --- |
| curl | `GET /v1/sessions/{session_id}/events/stream` |
| CLI | `ant beta:sessions:events stream` |
| Rust | `client.beta().sessions().events().stream()` |
| PHP | `$client->beta->sessions->events->streamStream()` |
| Java | `client.beta().sessions().events().streamStreaming()` |
| C# | `client.Beta.Sessions.Events.StreamStreaming()` |
| Go | `client.Beta.Sessions.Events.StreamEvents()` |
| Ruby | `client.beta.sessions.events.stream_events()` |
| Python | `client.beta.sessions.events.stream()` |

Java and Rust share the call chain but end in different method names.